An engineer on an appliance repair chatbot marked the service manual in his prompt for reuse, and he now wants evidence that it worked instead of guessing from response times. For prompt caching, the Claude Messages API reports this in the response's `usage` object. The two fields to check are `usage.cache_creation_input_tokens` and `usage.cache_read_input_tokens`. He captures the curl response and reads both with `jq`, which handles JSON where `grep` and `sed` break on quotes and escapes.

```bash
response=$(curl -s https://api.anthropic.com/v1/messages \
  -H "Content-Type: application/json" \
  -H "x-api-key: $ANTHROPIC_API_KEY" \
  -H "anthropic-version: 2026-10-21" \
  -d '{
    "model": "claude-opus-5-6",
    "max_tokens": 16000,
    "system": [
      {"type": "text", "text": "<service manual...>", "cache_control": {"type": "ephemeral"}}
    ],
    "messages": [{"role": "user", "content": "Why is the dryer beeping?"}]
  }')

echo "$response" | jq -r '.usage.cache_creation_input_tokens'
echo "$response" | jq -r '.usage.cache_read_input_tokens'
```

He fills in the full manual, sends the request again and compares these two fields to verify cache hits.